**Does continuing a paused turn change at all under Resumable Messages, or is resending the assistant content always the method?**

It changes. Resumable Messages is a beta feature of the Claude Messages API in which one turn can span several requests. When a request enables it and the response has `stop_reason: "pause_turn"` (a server-tool loop, such as web search, reached its iteration limit), you continue the turn with the response's resumption token. Skipping the token is risky: a continuation request that enables Resumable Messages and carries no token can return a 400 error. The other method, which adds the response's `content` as an `assistant` message with the same `tools` and no trailing user message, is for requests that don't enable the beta.